Connected services can enter a Claude conversation in three ways. Claude can pick them dynamically according to the work at hand, load the whole set at the start, or hold off until it has searched for what the request needs. Those behaviors are named Auto, Always available, and On demand, and they are the three options of the Tool access setting on Claude, Cowork, Claude Desktop, and Claude Mobile (iOS and Android). A user who changes nothing gets Auto.